At a small events agency, Rashid adds attendee tracking to a meeting bot. After he adds one new include line, the build fills with complaints about undefined types.

The cause can be include order. The Zoom plugin's Meeting SDK Linux reference (partner-built, in anthropics/knowledge-work-plugins) notes that some Zoom Meeting SDK headers don't include their own dependencies, which produces undefined type errors. It gives two remedies. Standard includes such as `<ctime>` and `<cstdint>` go before the SDK headers. Related SDK headers go in dependency order, for example `meeting_audio_interface.h` before `meeting_participants_ctrl_interface.h`.

Rashid's file would then list its includes in this sequence:

1. `<ctime>`
2. `<cstdint>`
3. `meeting_audio_interface.h`
4. `meeting_participants_ctrl_interface.h`

With the dependencies first, their types are already declared when the compiler reaches the participants header that his tracking feature uses.